Before writing a parser, Lucia, a data engineer at a language school, wants to see what comes back when her script asks Zoom for server-side credentials. She needs the field names and a sample of each value.

The `build-zoom-rest-api-app` skill in the Zoom plugin from Anthropic's knowledge-work-plugins repository shows an example response to a Zoom Server-to-Server OAuth token request:

```json
{
  "access_token": "eyJhbGciOiJIUzI1NiJ9...",
  "token_type": "bearer",
  "expires_in": 3600,
  "scope": "meeting:read meeting:write user:read"
}
```

The JSON has four fields. `access_token` holds the token itself, `token_type` is `bearer`, `expires_in` is 3600 in this example, and `scope` is a single string with scopes separated by spaces. That last detail shapes Lucia's parser: to check whether `meeting:write` is present, she splits the `scope` string on spaces instead of treating it as a JSON array.